**Q: Which Claude plans get the secure form for PINs and API keys? We're on Team.**

As of Anthropic's Claude changelog entry dated Dec 18, 2026, the secure form was rolling out on Pro, Max, and Ultra plans, and on eligible Team and Enterprise plans. The form lets you type a PIN or API key during a browser task rather than pasting it into the chat. Two conditions matter for a Team account. The rollout covered eligible Team and Enterprise plans, so your plan has to be eligible. Team and Enterprise plans also don't include the cloud browser, which is one of the three browsers that the form works with. The other two are the built-in browser in Claude Cowork and Claude in Chrome.